`download`, on the `files()` namespace of the Anthropic Java SDK client, accepts a file ID such as `"file_abc123"` and returns a binary response. Its return type is `HttpResponse` from `com.anthropic.core.http`. The SDK uses this type for Claude API responses that aren't necessarily parsed as JSON.

```java
import com.anthropic.core.http.HttpResponse;

HttpResponse response = client.files().download("file_abc123");
```

The `client` variable is an `AnthropicClient`.